The Terraform folder containing `customer-bucket-setup-gcs.tf`, along with the `terraform apply` command and its `-var` values, should be kept after you set up a Google Cloud bucket for customer-owned storage in Enterprise Frontier Safeguards (beta). Retain the entire folder, not only the `.tf` file. The Claude Console stops displaying the command once **Test setup** passes or, if you use the Admin API, once the bucket is activated.